A volunteer maintains the tool that drafts a food bank's donor thank-you letters with Claude. He ran the install command on the office machine, the output scrolled past, and he cannot tell whether the new library version is the one Python now loads.

Once the `anthropic` Python SDK 1.x is installed, a single line answers that:

```
python -c "import anthropic, httpx2; print(anthropic.__version__)"
```

The command imports two packages. `anthropic` is the SDK, and `httpx2` is the maintained fork of `httpx` that 1.x uses as its HTTP layer. A printed version number shows that both imports succeeded and which SDK release the environment holds; it should begin with 1. The line checks the environment only, so the letter tool's own code still needs `python -m compileall -q <scope>`, plus any configured type checker and tests runnable without credentials.